**Q: Nightly batch job here. It should work through whatever is queued for our self-hosted Managed Agents environment and then quit. Is there a switch on the TypeScript `WorkPoller`, or do I count items myself?**

There is a switch, and it is called `drain`. The work poller is the SDK helper that polls a `self_hosted` environment's work queue and gives you each claimed session. Its `drain` option decides what happens when that queue is empty: stop polling, or keep waiting for new work to arrive. For a job that should end once the backlog is gone, turn `drain` on when you create `new WorkPoller()`.

Python's `work.poller()` uses the same name, `drain`, and Go's `environments.NewWorkPoller()` spells it `Drain`. Managed Agents is in beta on the Claude API and Claude Platform on AWS.